**Q: When accumulating a Claude stream, an empty list in a `message_delta` event means "nothing new," so the earlier value should stay. True?**

False. The test is whether the key is present, and an empty list is present. Under the rules the Claude SDKs share, set out in the CLAUDE.md contributor file of anthropics/anthropic-sdk-typescript, an accumulator applies a `message_delta` field only when it is present. An omitted key keeps the earlier value. A present key replaces the earlier value, even when the new value is an empty list. Usage counters get one special treatment: a `null` usage counter counts as omitted, so the earlier count is kept.